**Q: How many charts does initiating-coverage make, and in what format?**

Between 25 and 35. Task 4 (Chart Generation) of the initiating-coverage skill, part of the equity-research plugin in Anthropic's financial-services repository, generates professional financial charts for the initiation report as PNG or JPG files at 300 DPI. The detailed instructions that Claude loads for this work are in `references/task4-chart-generation.md`. Twenty-five is a firm minimum, and the skill specifically says not to create only 10-15 charts. It also disallows low-quality or placeholder images, and asks for a unique, well-formatted chart for each visualization.